A connector ID, a skill name, and a skill version are stored together for an individual user when that user approves a connector's skill for loading by Claude. On Claude Enterprise, this record is one of the exceptions to customer-managed encryption key (CMEK) coverage, since Anthropic's key is what encrypts it. The record is created by selecting **Always allow**, an option that depends on skills from connectors being on.